Changing the GitHub repositories on a Claude Tag Bundle leaves a record. For example, an admin at a Claude Enterprise organization might use the Claude Tag API, which is in beta, to add `acme/web` to the list of repositories that Claude can write to from Slack. That repository change is recorded as an event in the Claude Tag Activity Feed.